**Components of CrowdStrike Charlotte AI?**

Three are combined in Charlotte AI, CrowdStrike's Claude-powered agentic security analyst for the Falcon platform. The first is a set of turnkey CrowdStrike agents. The second is AgentWorks, which is for custom agent development, where a team creates security agents of its own. The third is Agentic SOAR, which handles cross-platform orchestration and natural language interactivity. A team that wants ready-made agents looks to the turnkey ones, a team that wants to build its own uses AgentWorks, and a team coordinating work across platforms uses Agentic SOAR.